The **Include your draft PRs** toggle and the option you select in your PR Steward settings are checked first when deciding whether PR Steward starts on a pull request you opened. PR Steward is Claude's agent for GitHub pull requests, and its options, found under **PR Steward** in **Settings > Code** on claude.ai, are **Off**, **Only when tagged**, **Act on its own** and **Customize**. Both checks happen before PR Steward reads any instructions.